**Odd one: I deleted a Claude Platform user profile five minutes ago, retrieving it gives 404, yet inference calls with that ID still work. Bug?**

That is expected behavior. After a delete, the user profile endpoints return a `404` for the ID, but inference requests carrying the deleted `uprof_` ID can keep succeeding for up to about 10 minutes. Past that window, the platforms that check the ID on every request reject such requests with a `400`.

A successful inference call therefore doesn't mean that the delete failed. Whichever platform you use, stop sending the deleted ID on requests.